**Am I right that Zoom sends different webhook events for deactivating a user and for removing one?**

You are right. The webhooks reference in the partner-built Zoom plugin, which lives in Anthropic's knowledge-work-plugins repository, lists them separately: `user.deactivated` fires when a user is deactivated, and `user.deleted` fires when a user is removed.

The plugin lists five user events altogether. The other three are `user.created` for a new user being added, `user.updated` for a change to user details, and `user.activated` for a user being activated. To receive any of them, select them in the Marketplace portal or include their names in the subscription's `events` array. User lifecycle management is one of the uses that the plugin names for webhook subscriptions.